Step 4 of Anthropic's single-agent-loop-kit process, the step for calling a subagent as a tool, says to let the main agent check the subagent's conclusion against data it can read cheaply. The support-desk as-tool run of 2026-10-09 skipped this when it turned `diagnostics` into a tool. Its router, the agent that routes requests and writes the final reply, has no data tools, so it can only check the conclusion against the `evidence` list in the result. Giving the router `lookup_error_code` would have been a second change.